**When an agent follows the workspace's default geography**

Some Claude Managed Agents agents have their model requests served according to the workspace's default inference geo. The default that counts is the one in effect at serving time, request by request, so a change to it affects later requests. That behavior belongs to agents whose `model` object has no `inference_geo`. Giving that field the value `"us"` or `"global"` pins the geography instead.